**Q: Prompts or evals first? What's Kepler's take?**

Evaluation comes first. The Kepler team, which builds the Kepler Finance research platform on Claude, names this best practice "Invest in evaluation before prompts." It recommends automated pipelines that test Claude's output against known-correct answers at every stage, with each stage tested independently and the full pipeline tested end-to-end. The team's reason, as given in Anthropic's April 30, 2026 article, is: "In finance, a silent regression is how you lose a client permanently." Kepler follows this itself by testing every prompt change, model upgrade and context modification against thousands of cases before going to production.